**Code review: replying to a custom tool call in Claude Managed Agents**

A pull request adds handling for `run_linter`, a custom tool on a Claude Managed Agents agent (beta, `managed-agents-2026-04-01`). A custom tool is one that the client runs itself. When the agent's `agent.custom_tool_use` event pauses for approval, the script posts this body to `/v1/sessions/$SESSION_ID/events` and then does nothing more:

```json
{
  "events": [
    { "type": "user.tool_confirmation", "custom_tool_use_id": "sevt_abc123", "result": "allow" }
  ]
}
```

**Comment 1: wrong ID field.** A `user.tool_confirmation` event names its target with `tool_use_id`, even when the call being confirmed belongs to a custom tool. The name `custom_tool_use_id` belongs to `user.custom_tool_result`. The corrected body is:

```json
{
  "events": [
    { "type": "user.tool_confirmation", "tool_use_id": "sevt_abc123", "result": "allow" }
  ]
}
```

**Comment 2: the tool never runs.** Answering `allow` grants permission, but it does not execute the linter. The script has to run the tool and POST the output to the same events endpoint:

```json
{
  "events": [
    {
      "type": "user.custom_tool_result",
      "custom_tool_use_id": "sevt_abc123",
      "content": [{ "type": "text", "text": "No linting errors found." }]
    }
  ]
}
```

**Comment 3: the decision is hard-coded.** The script sends `allow` for every paused call without looking at it. The answer should come from a person or from a rule that the application applies. This job runs overnight with nobody watching, and for an unattended run the right `result` for a paused call is `deny`.

Changes requested on all three points.